**Which account runs plugin hooks on an SSH host**

The SSH user is the account under which most plugins' hooks execute on a Mac or Linux host, with no guarantee that they run. This holds for Claude Desktop SSH sessions opened from a Linux or Mac computer that uses Vertex AI, Foundry, Bedrock or a gateway. Two setups are excluded: a Claude apps gateway serving `code:` settings, and the Enterprise Admin Console. The release that introduced these SSH plugin hooks was v7.37095.0, on 2026-11-24.